**Reading a refused command in a worktree-isolated session**

A Bash, PowerShell, or Monitor command can be refused by Claude Code before it runs when the session is isolated in a worktree. To find out why, read what follows the phrase `is isolated in the worktree <path>, but`, since the reason comes directly after it. If the text mentions the "shared checkout", that is its name for your main checkout. Refusals with this wording come from Claude Code's worktree isolation checks.